The `cold-start-interview` skill of the `regulatory-legal` plugin (anthropics/claude-for-legal) shows a short preamble before the interview starts. It states the plugin's audience: "`regulatory-legal` is for people who track regulatory developments, assess policy gaps, and manage compliance obligations." For anyone whose area is different, the preamble points to another command:

```
/legal-builder-hub:related-skills-surfacer
```